**`requires-python = ">=3.9"` and its companions**

`requires-python = ">=3.9"` declares a Python 3.9 floor, and it has to be raised before a project adopts the `anthropic` Python SDK 1.x, which needs Python 3.10 or newer.

```toml
requires-python = ">=3.10"
```

The same floor can also be recorded in trove classifiers (the package metadata labels that list supported Python versions), a `3.9` entry in the CI matrix, tox or nox environments, and a `python:3.9` base image. Dropping 3.9 is a decision for the project's owners, best made as a separate, visible change.